# Offboarding memo: Claude API keys that a departing engineer leaves behind

When someone leaves an organization on Claude Platform, each type of Developer API key (the secret created in the Claude Console and sent with each request) reacts differently.

| Key type | Acts as | Effect of the engineer's departure |
|---|---|---|
| Personal key | The engineer | Stops working |
| Service account key | A service account | None; it stops when the service account is archived |
| Workspace key (legacy) | No one | None; it stops when its workspace is archived |

The last row is the one to follow up. A workspace key goes on working after everyone who set it up has gone. Replacing it improves security and observability, so add each workspace key the engineer used to the handover list.

For every integration on that list, write down where the code runs. No one credential replaces all workspace keys, and the location settles which of three options applies:

* **The workload has an identity provider.** Move it to Workload Identity Federation. That method needs no long-lived key.
* **A teammate will run the code on their own computer.** That teammate switches to CLI sign-in.
* **Neither description fits**, as with a server where no identity provider is available. Only this remaining code gets a personal key or a service account key.

Within the third group, a tool that only one person runs and that asks for a key takes a personal key. A shared or unattended workload takes a service account key, which does not stop working when one person leaves, so the next departure will not interrupt it.